An organization owner at an e-learning company has connected its Slack workspace, and course teams keep asking for Claude to be switched on channel by channel. The admin would rather set one default for everyone.

The `anthropic_beta_claude_tag_slack_workspace` resource in Anthropic's Terraform provider handles this. It manages the settings of a workspace that is already set up in Claude Tag, such as one an owner connected. Here a data source supplies the workspace's ID:

```hcl
data "anthropic_beta_claude_tag_slack_workspace" "main" {
  find_one_by = {
    slack_workspace_id = "T01ABCD2EFG"
  }
}

resource "anthropic_beta_claude_tag_slack_workspace" "main" {
  id = data.anthropic_beta_claude_tag_slack_workspace.main.id

  settings = {
    enabled = true
  }
}
```

This turns Claude on in every channel that sets no value of its own. The first apply irreversibly clears omitted settings, so list any worth keeping. The Claude Tag API is in beta, for Claude Enterprise organizations only.